Renee runs finance for a small furniture maker, and her managing director wants to know before Monday's meeting why marketing spend overshot the plan in March. She has the totals but needs the gap broken into causes and written up in sentences a director can read.

The variance-analysis skill in the finance plugin of Anthropic's GitHub repository anthropics/knowledge-work-plugins is built for this job. A variance is the difference between an actual figure and a comparison figure. The skill decomposes variances into drivers, with narrative explanations and waterfall analysis, which bridges a starting value to an ending value through signed contributors. Its stated uses are budget vs. actual analysis, period-over-period changes, revenue or expense variances, and variance commentary for leadership.

The argument hint is `<line item> <period> vs <comparison>`, so Renee supplies marketing spend, March, and budget. A qualified financial professional should review the result before it is used in reporting.